**Go/no-go checklist for switching a service to Claude API version `2026-10-21`**

Tick each line before changing the `anthropic-version` header. An unticked line is a no-go for that service.

**Hosting**

- [ ] The service runs where the version was released: the Claude API, Claude Platform on AWS, Claude Models on Google Cloud (Anthropic managed), Claude Models on Google Cloud (Google managed), or Microsoft Foundry.
- [ ] If it runs on Amazon Bedrock instead, its model is Claude 4.7 or later. A service on an earlier Claude model on Bedrock is not switched and keeps its current API version.

**Messages API request bodies**

- [ ] No `assistant` message holds a `document` block directly. Version `2026-10-21` made that placement a 400 error.
- [ ] No `user` message holds a `text` block with a non-empty `citations` array. The version made this a 400 error as well.
- [ ] The citations check also looks inside `search_result` blocks in `user` messages, because a `text` block nested there is rejected in the same way.

**Admin API response readers**

- [ ] Code that shows an RBAC (role-based access control) role reads `display_name`. The `name` field stopped being returned on roles in this version.
- [ ] Code that reads organization rate-limit entries uses `group.type`, which replaced `group_type`.
- [ ] Code that reads workspace rate-limit entries uses `group.type`.
- [ ] Code that sets a workspace's rate limits and parses the response uses `group.type` there too.